# Which server tool results supply URLs to `web_fetch` in the `anthropic_beta_agents` data source

The Anthropic Terraform provider, which is in public beta, manages an Anthropic organization and its Claude Managed Agents resources as code. Its `anthropic_beta_agents` data source returns agents in a read-only list called `items`. Inside each item, the following block records which results of the web_search and web_fetch tools contribute URLs that may be fetched:

```text
items.tools.agent_toolset_20260401.configs.web_fetch.url_sources.server_tool_results
```

The block is null when it has not been set, which allows the results of both tools. Its schema has four nested variants: `all`, `except`, `none` and `only`. Two of them, `all` and `none`, are empty and have no attributes. The other two each carry a list named `tools`.

The two lists have opposite meanings. `except.tools` names the tools whose results do not contribute fetchable URLs, so it works by exclusion. `only.tools` names the tools whose results do contribute, so it works by inclusion.

Both lists follow the same size rule. Each holds between 1 and 128 entries, and every entry has a different name. An empty list is rejected in either place, because an empty variant already expresses the same idea. Leaving out no tool's results is written as "all" instead of an empty `except` list, and allowing no tool's results is written as "none" instead of an empty `only` list.

An entry in either list has a single read-only attribute, `name`, of type String, which is the name of the tool. Names are compared exactly, so upper and lower case letters count as different characters.